**Q: How many tools does the Omni Analytics plugin for Claude have, and what are some of them called?**

The Omni Analytics listing in the Claude marketplace shows 24 tools. The list opens with `askOmni`, `getData`, `runQuery` and `runSavedQuery`, and it also contains `pickModel`, `pickTopic` and `listBranches`. The remaining seventeen include content tools such as `searchContent` and `listDocuments`, app tools such as `getApp` and `putApp`, three dashboard download tools, and a final group that ends with `listLlms` and `queryUsageAnalytics`. The plugin as a whole is described as a way to ask questions about your business through Omni's semantic model.